One arrangement is enough for an organization that handles protected health information (PHI) on the Claude API. It does not need zero data retention (ZDR), under which prompts and responses are not stored at rest once the response is returned, apart from what is needed to comply with law or combat misuse. The alternative allows retention but adds safeguards for PHI, and its list of covered features differs from the ZDR list. That alternative is HIPAA readiness.